**Q: Does prompt caching make every Claude request cheaper, or is it a niche thing?**

Neither description fits. Prompt caching is only useful when your application repeatedly sends the same content to Claude, because the feature works by reusing preprocessing done on content that Claude has already handled. If every request you send is entirely new text, there is nothing to reuse.

That condition is far from rare, though. Repeated content happens extremely frequently in real applications, where the same text often appears across multiple requests in a session. If you call Claude on Amazon Bedrock, look at several consecutive requests and check whether any text recurs. When it does, prompt caching can make those requests cheaper and faster.